**Q: Two teammates disagree. One says `xhigh` on Claude Sonnet 5.5 burns more output tokens than `high` for JSON reasoning tasks, the other says it's a wash. Who's right?**

Both can be, because it depends on how each of them requests the JSON. Assume adaptive thinking in both cases.

With structured outputs, where the response text is schema-matching JSON, `xhigh` effort uses more output tokens than `high`.

With JSON requested in the prompt, the total stays about the same as at `high`. In that setup Claude Sonnet 5.5 often writes its working in the response text ahead of the JSON. At `xhigh` the working moves into thinking, so tokens shift rather than pile up, and the model nearly always returns the JSON alone.